**`ant` CLI command structure**

The `ant` CLI, the command-line tool for the Claude API, builds every command from a resource followed by an action. Flags come last, and a colon joins a nested resource to its parent.

```text
ant <resource>[:<subresource>] <action> [flags]
```

Two commands that follow the pattern:

```bash
ant models list
ant messages create --model claude-opus-5-6 --max-tokens 1024 ...
```

Running `ant --help` prints the full resource list. Appending `--help` to any subcommand prints the flags that the subcommand accepts.